`BASH_MAX_TIMEOUT_MS` caps the timeout that the model may set for a foreground Bash or PowerShell tool command in Claude Code. It is measured in milliseconds and defaults to 600000, or 10 minutes. The effective ceiling is whichever is larger, this value or `BASH_DEFAULT_TIMEOUT_MS`. If that effective ceiling is longer than 2 hours, it also becomes the maximum time limit for background commands in unattended sessions. The background time limit requires Claude Code v2.1.285 or later.